For navigation and tab handling in a Claude Messages API request, the relevant members belong to one toolset entry rather than to separate named tools. Four of them carry "tab" in the name: `new_tab`, `switch_tab`, `list_tabs` and `close_tab`. The fifth is `navigate`. Overrides for any of these are written under that member's name in `configs`, such as `configs.switch_tab`. The toolset that contains them is the browser toolset, `browser_toolset_20260801`.